**`vault_credential` objects and their IDs (Claude API, Managed Agents beta)**

`vault_credential` is the `type` value of the object that the Claude API returns after `POST /v1/vaults/{vault_id}/credentials` creates a credential in a Managed Agents vault. The object's `id` is the credential's unique identifier and begins with `vcrd_`. Its `vault_id` names the vault that the credential belongs to, and a sample vault ID begins with `vlt_`. These three fields, excerpted from a response, look like this:

```json
{
  "id": "vcrd_011CZkZEMt8gZan2iYPQfSkw",
  "type": "vault_credential",
  "vault_id": "vlt_011CZkZDLs7fYzm1hXNPeRjv"
}
```